# Troubleshooting: "Couldn't connect to Microsoft Graph" in Claude for Outlook

**Symptom.** The setup screen of the Claude for Outlook add-in says "Couldn't connect to Microsoft Graph". Microsoft Graph is the service through which the add-in reads mail and calendar data.

**Possible causes.** Access to your mailbox may not have been approved yet, or sign-in may have failed for another reason. The message is one of three that people may see when the organization skipped Microsoft Graph admin consent. The other two are "Connect your mailbox" and "Your admin needs to approve access". Trying again from any of these screens may bring up Microsoft's own "Need admin approval" window.

**First step.** Select Retry. If a Microsoft sign-in window opens, complete the sign-in. A window that says "Need admin approval" means your Microsoft 365 administrator has to approve access for the organization.

**If the message comes back.** Ask your Microsoft 365 administrator whether they have completed Microsoft Graph consent. What you send them depends on the button your screen shows:

- With "Copy error for support", send the copied text.
- With "Copy link for your admin", send the link.

**Working while you wait.** Select "Continue without mailbox access" to use Claude in the meantime. Triage, search, and free/busy lookups remain off until the connection works.